**Reaching contracts, signatures, messages and documents**

In-house contract work touches several outside systems, and four of them come preconfigured in one plugin. Contract lifecycle management is served by Ironclad. Signature status and envelope tracking come from DocuSign. Searching messages, reading channels and finding discussions run through Slack, while searching, reading and fetching documents run through Google Drive. These four connectors are defined in the `.mcp.json` file of the Commercial Counsel plugin, whose directory is `commercial-legal` in Anthropic's claude-for-legal GitHub repository.